**There's a stretch in our Activity Feed with no per-request Inference hooks entries. Did we lose logs?**

Check the start of the gap for an `inference_hooks_circuit_breaker_tripped` activity. In Claude Enterprise Inference hooks, the circuit breaker stops enforcement after sustained webhook failures from your AI security server, the HTTPS service that gives allow or deny verdicts. Every trip produces exactly one activity of that type.

For as long as the breaker remains tripped, the Activity Feed records no per-request Inference hooks activities. The single trip entry is the only record the feed holds for that window, so silence following it is expected. During that time, requests were governed by your organization's failure handling setting.